Users of some apps find an additional request on the approval page of Sign in with Claude, which is in beta: they are asked to let the app keep its access without signing in again. That request appears when the app is after a refresh token, a token that yields a new ID token with no return visit to Claude. The app turns on **Offline access** on its **Permissions** tab and, in its authorization request, adds `offline_access` to `scope`, which is what changes the page.